A newsroom's weekly Claude digest, produced by a recurring job, suddenly changes format. The tools developer wants a bot that posts an alert whenever someone adds, changes, or removes one of these jobs, and she has been searching the organization's logged events for a matching entry.

There is none to find. The Compliance API's Activity Feed does not record when a user creates, edits, or deletes a scheduled task. An alert bot built on that feed would stay silent through all three actions, and the silence would not show that a task is unchanged. Polling the task itself is also unavailable, because no Compliance API endpoint lists or retrieves scheduled tasks.

For a Claude Enterprise organization, the remote session list does return cloud runs of Cowork scheduled tasks. She can retrieve those transcripts to read what happened in each run.